For safety, protocols drafted by Anthropic's clinical-trial-protocol skill (anthropics/healthcare) group participants by the treatment they actually received and count anyone given even a partial dose, leaving out those randomized but never dosed. That as-treated group, the basis for all safety analyses, is the Safety population. A separate need is a sensitivity check on one endpoint using only participants whose baseline and post-baseline measurements for it are valid. Where applicable, the skill meets that need with the Evaluable population.